**Where each query's results are saved in a banking tear sheet**

As soon as a data query comes back, Claude is told to put its results in a file. The profile goes to `company-profile.txt`, raw financials to `financials.csv`, and segment data to `segments.csv`, which is left unwritten when no segment data is returned. The company's multiples belong in `valuation.csv` and peer data in `peer-comps.csv`. Deals are stored in `ma-activity.csv`, while relationship and ownership results go in `relationships.txt`. All seven files sit in `/tmp/tear-sheet/`, as specified by the IB/M&A reference of the tear-sheet skill in S&P Global's plugin in anthropics/financial-services.